**Four assumptions to drop before offering EFS on Google Cloud**

Enterprise Frontier Safeguards (EFS) is available for Claude models on Google Cloud (Google managed) to platforms, meaning companies that serve Claude to their own customers ("end customers") from a Google Cloud project. EFS is in beta, a stage that Google Cloud calls Preview. Each assumption below is followed by what actually holds.

**"Retained data is kept somewhere outside our project."**
Under EFS, retained prompts and responses are written to a Cloud Storage bucket in a Google Cloud project that the platform itself owns.

**"Our main project already calls Claude, so it's the natural place to start."**
A project that is serving production traffic is the wrong choice, because its requests can be refused while setup is under way. Pick a project with no production traffic and reserve it for end customers who use EFS.

**"A signed BAA clears us for health data."**
A Business Associate Agreement (BAA) with your cloud provider changes nothing here: traffic that includes protected health information (PHI) must not use EFS. A BAA with Anthropic has a separate consequence. If your company holds one, your organization can't get EFS on this platform at present.

**"Every way of calling Claude from the project is covered."**
Batch prediction falls outside EFS, and further EFS limits apply beyond that one. Coverage also depends on the model. Google maintains the list of models that EFS covers at https://docs.cloud.google.com/gemini/platform/models/partner-models/claude/enterprise-frontier-safeguards, so compare the models you plan to serve against it.